**Q: We're a PowerShell shop and our Windows devices run Claude Desktop on 3P without Git for Windows. How should I write a hook that checks tool calls through PowerShell and can really block them?**

Set both `"shell": "powershell"` and `"onFailure": "block"` on the hook, and start your program with the call operator, `&`:

```json
"shell": "powershell",
"onFailure": "block",
"command": "& \"C:\\path\\guard.exe\""
```

Make the program the last thing that the command runs, and don't redirect its stderr. In a `PreToolUse` hook, the program exits with 0 to let the tool call go on and with 2 to block it. A `.ps1` script does so through its own `exit 0` or `exit 2`. Start the program from the command, not from inside a script, and don't end the command with `exit $LASTEXITCODE`.